# How to follow a raw response through helpers and fixtures (`anthropic` Python SDK 0.x to 1.x)

Raw responses often travel away from the line that created them. The steps below find every line that must change when a value from `.with_raw_response` (the accessor that returns the HTTP-level response object) crosses function boundaries.

**1. Start at the call.** Search for `.with_raw_response.` and trace each result through variables, return values and test fixtures. A `.text` or `.parse()` on an object that does not come from such a call is left alone.

**2. Label each value sync or async.** The evidence is the client the accessor hangs off (`AsyncAnthropic` or another `Async*` client), or an `await` on the `.with_raw_response...(...)` call itself. An enclosing `async def` is not enough on its own.

**3. Replace the old type.** Imports and annotations of `anthropic._legacy_response.LegacyAPIResponse` become `anthropic.APIResponse` for sync values and `anthropic.AsyncAPIResponse` for async ones.

**4. Turn properties into calls.** `r.text` becomes `r.text()` and `r.content` becomes `r.read()`. This applies to the sync client too; async values use `await r.text()` and `await r.read()`.

```python
import anthropic

# 0.x: annotated LegacyAPIResponse, returned raw.content
def body_bytes(raw: anthropic.APIResponse):
    return raw.read()

async def body_bytes_async(raw: anthropic.AsyncAPIResponse):
    return await raw.read()
```

**5. Compare async call sites with the 1.x pattern.**

```python
raw = await client.messages.with_raw_response.create(...)
print(raw.headers["request-id"], await raw.text())
message = await raw.parse()
```

The request is awaited once, each body read is awaited once, and the header lookup has no `await`.

**6. Look for double awaits.** Where a helper such as `body_bytes_async` has already awaited the read, the value it hands back is finished and takes no second `await`.